Someone without a lawyer who needs legal advice before a termination is directed to a regulator's referral service, and the body depends on location. In the US it is the state bar. England & Wales has the SRA and the Bar Standards Board, while Scotland, Northern Ireland, Ireland, Canada and Australia map to the Law Society; other places use their equivalent. Anthropic's employment-legal plugin gives this guidance to non-lawyer users in the gate of its `termination-review` skill, in the claude-for-legal repository.